Making a quick update to Airtable without leaving a Claude chat is one of the uses that the Claude marketplace describes for the Airtable connector. The same page says a user can put questions to their Airtable data, add new records or revise existing ones, and run analysis on that data, in its words "all through conversation". These capabilities are the listing's own claims for the connector.